**Asking about workflows, runs and tasks, then acting on them**

Someone who wants answers about their workflows, runs, tasks, users or data sets, and who also wants to act on those things, is the kind of user one Claude marketplace entry describes. It pairs questions with action, and it says that the action is taken "safely." The entry is the Process Street integration, and the items in question are the user's own Process Street data.